**Five mistaken beliefs about the hillclimb/v2 report schema**

A hillclimb eval compares variants (successive versions of a prompt, skill, toolset or code) and hands its results to a renderer through `state.json`. These assumptions lead to misleading reports.

**"The baseline is whichever variant is called `baseline`."** The renderer goes by position in the `variants` array: the first entry is the baseline. The winner is the variant named by `summary.best_variant`, and when that field is missing the last entry gets the title.

**"`target` is free text."** It is optional, but when present it takes one of four strings: `"system_prompt"`, `"skill"`, `"tools"` or `"code"`.

**"A failed attempt drags the average down."** Failed attempts logged in `errors.jsonl` and rows with `status:truncated` are kept out of the means altogether. They are counted in `Variant.errors`, whose fields are `total`, `by_class` (error class to count) and `truncated`, and the report announces them with a "WARNING N not scored" badge.

**"I can override a score by writing it into `Variant.metrics`."** That map, `{ [metric_id]: number }`, exists for summary-only metrics. If the same metric shows up in `examples[].results`, the UI derives it from the rows and your value is disregarded.

**"The renderer works out the range and direction of my metric."** A `Metric` whose raw scores have a different upper bound from its kind's default (1 for binary, 10 for float and judge), such as 5 or 100, must declare `scale`. Direction comes from `better`, which is `"higher"` unless you say otherwise and which governs delta colouring; a smaller-is-better metric needs `better: "lower"`.